**Timeline: one meeting through the Zoom plugin's Node.js orchestrator**

This sequence follows the runnable example in the REST + webhooks chaining guide of the partner-built Zoom plugin, which lives in Anthropic's knowledge-work-plugins repository. The app exposes `/api/meetings` for REST calls and `/webhooks/zoom` for Zoom's events.

**Endpoint validation.** An `endpoint.url_validation` event reaches `/webhooks/zoom`. Ahead of the signature check, the app hashes `payload.plainToken` with HMAC-SHA256, keyed by `ZOOM_WEBHOOK_SECRET`, and returns `{ plainToken, encryptedToken }`, where `encryptedToken` is the hex digest.

**Token exchange.** A caller posts to `/api/meetings`. With nothing cached, the app sends a POST to `https://zoom.us/oauth/token`, passing `grant_type=account_credentials` and the `account_id` from `ZOOM_ACCOUNT_ID` in the query string. The `Authorization: Basic` header carries `ZOOM_CLIENT_ID:ZOOM_CLIENT_SECRET` encoded in base64.

**Meeting creation.** The app reads the host from `ZOOM_HOST_USER_ID`, which server-to-server creation requires, and stops with a 500 `missing_host_user_id` error if it is unset. Otherwise it posts `topic`, `type: 2`, `start_time`, `duration` (30 by default) and `timezone` (`UTC` by default) to `https://api.zoom.us/v2/users/{hostUserId}/meetings` with the Bearer token.

**First record.** The new meeting enters the in-memory store as `scheduled` with zero participants. The webhook handler uses the same store, and an event for an ID that is not yet there creates an entry marked `unknown`.

**Live events.** The handler looks up each event by `payload.object.id`. On `meeting.started` the status becomes `in_progress`. Each `meeting.participant_joined` adds one to the count, and each `meeting.participant_left` subtracts one, with zero as the floor.

**Close.** On `meeting.ended` the status becomes `ended`. As with the earlier events, the handler responds 200.